**I see "we don't offer that" handled twice in Anthropic's Python insurance chatbot prompt for Claude. Where are the two spots, and how do they differ?**

One is a rule and the other is a demonstration. The rule sits in `ADDITIONAL_GUARDRAILS`, the list of dos and don'ts: "If asked about an insurance type we don't offer, politely state that we don't provide that service."

The demonstration is the first sample conversation in `EXAMPLES`:

```text
<example 1>
H: Hi, do you offer commercial insurance for small businesses?

A: Ah! Unfortunately, we don't offer commercial insurance at this time.
However, we do provide a range of personal insurance products including car insurance and electric car insurance.
Would you like to know more about these offerings?
</example 1>
```

The sample goes a step beyond the rule by pointing the customer to car and electric car insurance.